The Sites group is one of the Zoom Phone tables in `granular-scopes.md`, the granular OAuth scopes reference in the Zoom plugin of Anthropic's knowledge-work-plugins repository. Each endpoint in it, from creating a phone site to deleting a site setting, appears with exactly two scopes: one ending in `:admin` and one ending in `:master`. Getting phone site details, for instance, lists these and nothing else:

```
phone:read:site:admin
phone:read:site:master
```

An unsuffixed form, meaning a scope with neither ending, is not listed for any Sites endpoint.